**Decision guide: which skill fits a litigation task in Claude Cowork?**

Litigation Legal is one of twelve practice-area plugins for legal teams in Claude Cowork. Its scope covers portfolio management (matters, deadlines, holds, demands, outside counsel) and work product (patent and civil claim charts, chronologies, depo prep, privilege logs, brief drafting), and it adjusts to in-house, firm or solo practice. Three of its skills, plus one that you create yourself, match these needs.

| Need | Skill |
|---|---|
| Tell the plugin how your practice works | `/cold-start-interview` |
| Order the events in a matter | `/chronology` |
| Write part of a brief | `/brief-section-drafter` |
| Repeat your own memo workflow | `/research-memo` (you save it) |

**Choose `/cold-start-interview`** to produce the practice profile. This house cold-start branches by role (in-house, firm associate, solo) and by side (plaintiff, defense, both), and it captures risk calibration, landscape and house style.

**Choose `/chronology`** for a new or updated timeline. It works from declared document sources and uploads, pulling out dated events, de-duplicating them and tagging them by significance per the matter theory.

**Choose `/brief-section-drafter`** for a brief section in house style that is consistent with the case theory. Every fact is cited, every case is checked and every argument is tied to the theory.

**Create `/research-memo`** after you have run a research memo, because it is your own skill and does not come with the plugin. Tell Claude:

```
Make what we've done in this task so far into a skill called /research-memo, with my house format, citation style, and jurisdictions built in.
```

Once teammates have it, memos read the same way whoever picks up the request.